Who writes the search queries, downloads the pages and processes the results when a Claude API application needs information from the web? With Anthropic's server-side tools, Claude handles all three automatically, and the developer's part is limited to including the tool definitions in the request. A research assistant built this way needs no client code for running a search or fetching a page. The two tools involved are web search, for searching the web, and web fetch, for retrieving the content of a page.